**Our old `coordinator` agent in Claude Managed Agents had its advisor as an entry in the `agents` array. I'm switching to `multiagent_20261001`, so I just copy that entry into the new roster?**

Don't. On the `multiagent_20261001` type in Claude Managed Agents (beta), the advisor, a model the agent consults mid-turn, is only the `advisor` member of the `multiagent` block. It is never a `{"type": "advisor"}` entry in `subagents.predefined_agents`.

```text
multiagent: {
  "type": "multiagent_20261001",
  "advisor": {"type": "enabled", "model": ...}
}
```

The member defaults to disabled, and changing type replaces the whole block, so leaving it out drops the advisor. If the advisor was your only entry, also set `subagents` and `workflows` to `{"type": "disabled"}`. Advisor models aren't available on Amazon Bedrock.